**How tool approval is decided in the Python Agent SDK**

Some tools can be approved automatically while the rest go on to a further decision. In the Claude Agent SDK for Python, tools on a permission allowlist are auto-approved, and every other tool remains available to Claude but is passed to `permission_mode` and `can_use_tool`, which decide on it. That allowlist is the `allowed_tools` option of `ClaudeAgentOptions`, written like `allowed_tools=["Read", "Write", "Bash"]`. It governs approval only, so it cannot shrink the toolset; `disallowed_tools` is the setting for blocking tools.